The Files API upload response on Claude Platform is a JSON file object. For a PDF it looks like this:

```json
{
  "id": "file_011CNha8iCJcU1wXNR6q4V8w",
  "type": "file",
  "filename": "document.pdf",
  "mime_type": "application/pdf",
  "size_bytes": 1024000,
  "created_at": "2025-01-01T00:00:00Z",
  "downloadable": false,
  "expires_at": null
}
```

The `id` is the value that later requests pass as `file_id`. In this sample, `mime_type` is `application/pdf`, `size_bytes` is 1024000 and `expires_at` is `null`. `downloadable` is `false` because the developer uploaded the file. The API reference describes every field of the object.